Tomasz keeps an inventory of the tools his marketing colleagues use, and for each one he writes down which outside service it talks to. Someone has just asked to add an ad reporting plugin to Claude, and his spreadsheet has an empty cell for the address.

For Adspirer Marketing Analytics, the Claude marketplace listing gives the answer under "What's included". The plugin contains one connector, named Adspirer Analytics, and it connects to `mcp.adspirer.com`. The listing describes the plugin as delivering its analytics through Adspirer's hosted Analytics MCP server, where MCP (Model Context Protocol) is the way Claude reaches an external service. Tomasz can record the connector name, the host `mcp.adspirer.com`, and Adspirer's statement that the plugin is read-only and never changes the user's accounts.